**The organization webhook endpoint object, field by field**

An organization webhook endpoint on the Claude API (beta header `webhooks-2026-10-07`) has nine string fields and one array of strings, `enabled_events`. Anthropic sets `id` (prefix `wep_`), `created_at` and `updated_at`, which record creation and the latest change. `name` and `description` are optional text for your own use. The ninth string, `signing_secret`, is absent below because only create and replace-secret responses include it.

```json
{
  "id": "wep_011CZkZDf8HnUq2mTxRbVn4s",
  "url": "https://example.com/anthropic-webhooks",
  "name": "Storage alerts",
  "description": "",
  "enabled_events": [
    "external_storage.failed",
    "external_storage.recovered"
  ],
  "state": "enabled",
  "disabled_reason": "",
  "created_at": "2026-10-20T19:00:00Z",
  "updated_at": "2026-10-20T19:00:00Z"
}
```